Designated support contacts are members of a Claude Enterprise organization who can reach Anthropic's human support without holding an Owner role. Primary Owners and Owners designate them. When chatting with Fin, the AI support bot, a support contact has the option to wait for a human. By default, Admins and Owners keep human support access. Other members have their conversations handled by Fin, and any escalation goes through the Primary Owner, an Owner or a designated support contact, who reaches out on their behalf.